**Widening what Claude's pull request reviews flag**

Out of the box, the automated GitHub pull request reviews offered on Claude's Team and Enterprise plans look for production-breaking bugs, not formatting preferences or missing test coverage. A team that wants more covered can commit written guidance to the repository, and that guidance adds to the default correctness checks. The feature is Code Review for Claude Code, and it takes its guidance from two files, named CLAUDE.md and REVIEW.md.